Jonas, a finance analyst, wants Claude in the budget-planning channel on Slack. He runs `/invite @Claude` and gets back: "You don't have permission to invite people to this channel".

The message means the channel or the workspace limits who can add people. Jonas still has two routes for adding Claude Tag, the product that answers `@Claude` mentions in Slack.

The first goes through the channel's settings. In Slack, he opens **Channel details** → **Agents & apps**, selects **Add**, and picks **Claude**. Some Slack versions call that area **Integrations**, so he should look for either name.

The second is to ask someone who can add people to the channel to add Claude for him. Once Claude is in the channel, Jonas mentions `@Claude` again to see whether it reacts and replies.